**`disableBypassPermissionsMode` (Claude Code)**

`disableBypassPermissionsMode` is a Claude Code setting that locks out bypass mode, one of the permission modes. Its usual home is managed settings, where administrators use it to enforce organizational policy. It isn't restricted to that tier, however: the setting works from any scope. An individual user can add it to their own settings to shut themselves out of bypass mode.